Omar, an analyst at a crypto trading firm, asks which wallets are busiest and which assets each one handles. When he sees the raw counts, they are keyed by IDs he doesn't recognize.

That is expected under the `tres-erp-rule-suggestions` skill of the TRES Finance plugin for Claude Code. Per-wallet counts come from grouping `subTransaction` by `belongsTo` with an `aggregationLimit` of 500. Since `belongsTo` yields IDs, the skill tells Claude to cross-reference them with the wallet data to get identifiers and names. For Omar's second question, a cross-tab groups by wallet and asset class together, with a limit of 1000:

```graphql
query {
  subTransaction(
    groupBy: ["belongsTo", "asset.assetClass.name"]
    aggregations: [{field: id, function: COUNT, alias: "count"}]
    aggregationLimit: 1000
  ) {
    groupedAggregations { groupKey results { alias value } }
    aggregationPageInfo { hasNextPage totalCount }
  }
}
```

Both results feed the optional `transaction_profile.txt` file.